Lorraine administers Claude for Government for a regional office. A team lead asks her to give his analysts access to a Claude model that another division already uses, and she needs to know where that is controlled.

The control sits on the seat tier. Each member is assigned a seat tier, and the models that member sees in Claude Desktop come from that tier's **Allowed models**. Lorraine changes the **Allowed models** of the analysts' tier to include the model.

Access changes immediately, but each analyst's model picker shows the update only the next time they start Claude Desktop. One more check: newer models can need a newer Claude Desktop version, so analysts on older installs may need an update first.